`PreToolUse`, `PostToolUse`, `PostToolUseFailure` and `PermissionRequest` are four of the hook events in the Python Agent SDK (`claude-agent-sdk`). `PreToolUse` is called before a tool executes. `PostToolUse` is called after a tool call succeeds, while `PostToolUseFailure` covers a tool execution that fails. `PermissionRequest` is called when a permission decision is needed. All four are values of the `HookEvent` type.

```python
"PreToolUse"          # before tool execution
"PostToolUse"         # after a tool call succeeds
"PostToolUseFailure"  # when a tool execution fails
"PermissionRequest"   # when a permission decision is needed
```